To exercise Rust code without contacting the real Claude API, you need control over what comes back and a view of what was sent. The beta Anthropic Rust SDK gives you both through one object, called `api` here. `api.push_message(Message::mock("Hi!"))` queues a reply, `api.client().messages().create(params).await?` makes the call against the mock, and `api.last_request().json()` returns the recorded request as JSON. That object is a `MockHttpClient`, imported from `anthropic::transport::mock`. Enable it by turning on the `test-util` Cargo feature:

```bash
cargo add anthropic --features test-util
```